A multimodel strategy on Claude Platform uses more than one Claude model in a workload so that frontier intelligence goes only where it is needed. Its target is the tail, the few hard tasks that dominate spend. Those tasks get frontier capability, and the rest of the workload avoids frontier rates. Anthropic measured a second model in two shapes, an advisor and an orchestrator. Multimodel architectures belong to the levers that trade cost against intelligence, not to the free wins such as prompt caching.